**One purchase, two errors it can clear**

Buying credits on the Claude Console's Billing page resolves two different refusals in Claude Platform OAuth linked billing (beta), the feature that bills your Claude API requests to a linked customer. If the customer's organization is new and never set up billing, your requests come back with HTTP `403` and the code `user_profile_not_billable`. If billing is in place and the credit is gone at the moment a request arrives, the status is `402` and the code is `linked_organization_spend_limit_reached`. A purchase can take some time to apply. Should either error persist right after it, send the request again later.